**Worked example: scoping a Zoom recording dashboard**

A developer is planning a dashboard that lists Zoom cloud recordings, shows their analytics and displays their registrants. To find the OAuth scopes, she opens `skills/oauth/references/granular-scopes.md` in the partner-built Zoom plugin of Anthropic's knowledge-work-plugins GitHub repository. That file matches Zoom API endpoints to granular scopes, draws on developers.zoom.us/docs/integrations/oauth-scopes-granular/, and uses names of the form `product:action:resource` with an optional `:admin` or `:master` ending.

Her home page calls "List all recordings", which maps to `cloud_recording:read:list_user_recordings`. Selecting a meeting calls "Get meeting recordings", whose scope is `cloud_recording:read:list_recording_files`. The analytics panel needs the summary and details endpoints, a settings panel reads the recording settings, and a registration tab lists registrants and gets the registration questions. Her read-only list is:

```
cloud_recording:read:list_user_recordings
cloud_recording:read:list_recording_files
cloud_recording:read:recording_analytics_summary
cloud_recording:read:recording_analytics_details
cloud_recording:read:recording_settings
cloud_recording:read:list_recording_registrants
cloud_recording:read:registration_questions
```

For a later version with editing, she notes four more: `cloud_recording:update:recording_settings` to change settings, `cloud_recording:write:recording_registrant` to create a registrant, `cloud_recording:update:registrant_status` to update a registrant's status, and `cloud_recording:update:registration_questions` to revise the questions. The file gives all eleven scopes `:admin` and `:master` variants.

One planned feature breaks the pattern. "List an account's recordings" has no unsuffixed scope in the file, so that view would use `cloud_recording:read:list_account_recordings:admin` or `cloud_recording:read:list_account_recordings:master`.